Keeping observability and evaluation together is the theme of two partner destinations for Claude OpenTelemetry traces, both described with the word "unified." The one presented as a platform for AI observability and evaluation is Arize AI. The one presented as an AI control plane for those same two jobs is Databricks. A developer tracing requests with the Claude API or the Anthropic SDK can pick either, since each accepts OTLP, the OpenTelemetry Protocol.